**Q: In our on-call channel, Claude Tag wrote out the rollback steps for me to run. A friend's team has it execute the rollback once approved. Why the difference?**

Admin-granted access decides this. What Claude Tag can do in a channel's tool connection, such as the deploy connection, depends on the access and permissions your admin gives it in that channel. In an on-call channel, those permissions determine whether Claude runs the runbook's rollback step itself or writes it out for a person to run. If you want Claude to execute the step, talk to your admin about its access there. Even with that access, Claude runs the rollback in this workflow only after the on-call engineer approves it in the alert's thread.